**Someone on a forum said computer use only works on the Claude API directly. I'm on Google's managed Claude offering, so am I out of luck?**

That forum post is wrong for this platform. Claude Models on Google Cloud (Google managed), which Google operates as part of Agent Platform, supports tool use, and the computer use tool is one of the supported tools. The browser use tool is supported as well, along with the Bash tool, the text editor tool, the memory tool and the web search tool.

Some server-side tools are missing, which may be where the rumor started. Code execution, web fetch and advisor aren't supported on the Google managed offering. Web search and web fetch are separate tools, and of those two only web search is available here.